**Calling List Plugin Marketplaces without a beta header**

A request to `GET /v1/organizations/plugin_marketplaces` in the Claude API (Claude Enterprise organizations only) does not have to opt in with a beta header, provided that it sends `anthropic-version`. The version header becomes mandatory precisely when the optional beta value is missing. That optional value is `ce-plugins-2026-09-01`, sent in `anthropic-beta`. The call below omits it and supplies the version instead.

```bash
curl https://api.anthropic.com/v1/organizations/plugin_marketplaces \
    -H 'anthropic-version: 2026-10-21' \
    -H "Authorization: Bearer $ANTHROPIC_API_KEY"
```